An approval prompt in the middle of a build puts a person back on the critical path of every Claude session running in parallel. For that reason Anthropic's AI-native SDLC playbook places human-approval checks among the Deploy-stage gates. It moves expensive checks out of the build as well, sending the full test suite to the commit or the pull request. What remains fires on every matching action, so it must be quick and limited to the changed file. These are the playbook's design rules for build-phase hooks.